Because agent sessions keep their history, sandbox state and outputs on the server by design, they come with a coverage limit. Claude Managed Agents, which is in beta, is not currently eligible for coverage under a HIPAA Business Associate Agreement (BAA). Looking for an eligible corner of the product will not help, as every one of its sub-features is likewise not eligible for HIPAA.